**Q: My SKILL.md keeps growing and it's now somewhere around 470 lines. What should I do before it gets out of hand?**

You are close to the threshold set by the skill-creator skill in Anthropic's `anthropics/claude-plugins-official` repository, which advises keeping `SKILL.md`, a skill's main instruction file, under 500 lines. As you approach that limit, it recommends adding another layer of hierarchy, along with clear pointers about where the model using the skill should go next to follow up.

Two related rules apply to the files you point to. Reference each one clearly from `SKILL.md`, with guidance on when to read it. For any large reference file, meaning one over 300 lines, include a table of contents.